**Does the Anthropic Python SDK's test suite call a real endpoint?**

By default it does not. Nothing in a default run of the anthropic-sdk-python suite reaches a real endpoint, because the tests that would do so are skipped. A contributor who wants those tests to execute has to opt in explicitly, which is done by setting `ANTHROPIC_LIVE=1` in the environment before running the suite.